"Is a chat assistant worth building for us?" asks the operations lead of an online language school. The developer who has to answer wants a checklist instead of a gut feeling.

Anthropic's customer support guide for Claude Platform supplies five indicators that a large language model (LLM) such as Claude should automate portions of a support process:

1. A high volume of repetitive queries
2. A need for quick information synthesis
3. A 24/7 availability requirement
4. Rapid scaling during peak periods
5. A consistent brand voice

The developer compares each one with the school's records. Rescheduling questions repeat daily, answers draw on several policy documents, students write overnight, January enrollment triples the queue, and replies vary in tone. All five indicators apply, which supports handing part of the support work to Claude.